A travel-planning app has a lead agent that hands hotel lookups to a helper agent. After the team gave the helper a connection to an outside tool server, starting any session returns a 400 error, although the lead agent itself was never changed.

In Claude Managed Agents (beta), this happens in a cloud environment with `limited` networking while `allow_mcp_servers` is `false`, its default. Session creation fails with a 400 if the agent declares an MCP server whose host is missing from `allowed_hosts`, the environment's list of reachable hosts. The check also covers any agent it can delegate to, which is why the helper's server breaks the lead agent's sessions.

There are two fixes in the environment's `networking` config. The team can add the MCP server's host to `allowed_hosts`, or set `allow_mcp_servers` to `true`, which allows the MCP endpoints configured on the agent.